A cooking app is adding a research helper that drafts notes on ingredients. In early trials with a home-built scraper, low-quality content farms kept turning up, and the team wants the helper to draw only on a handful of culinary sites that the editors trust.

The built-in web search and fetch tools in Claude Managed Agents (beta) fit this. Managed Agents is Anthropic's pre-built harness for running Claude as an autonomous agent. Its web tools search the web and retrieve content from URLs, and they can optionally be restricted by domain. An allowlist names the domains that the tools may use, which matches the editors' short list. A blocklist names domains to keep out, which would suit a team that wanted broad coverage minus a few known offenders. Neither restriction is required.